**Does `--remove-session-state` leave my runner completely clean?**

Not completely. In a self-hosted environment, a Claude Tag session can leave files on your runner, such as its local transcript, a copy of Claude's memory, uploaded files, and repository clones. Starting the runner with the `--remove-session-state` flag makes it delete most of those files when a session ends.

Two things survive the flag: the copy of Claude's memory and the repository clones that the runner reuses. If you want those removed, delete them yourself. When the goal is to keep a later session from reading files an earlier one left, run each session in its own fresh container.